**The message `Claude Code will automatically block this request`**

`Claude Code will automatically block this request` is a message that you may see in Claude Code auto mode after three blocks in a row by the classifier, the model that reviews Claude's actions instead of you. It signals a countdown: you have two minutes to answer the prompt. To keep the prompt waiting, press the Up or Down arrow key.